A turn event in the Hardware Buddy BLE Protocol is a one-shot message that the Claude desktop app fires for each completed turn. It contains the raw SDK content array: text blocks, tool calls, and any other content from the message. Events that serialize to more than 4KB are dropped, and that size is measured in UTF-8 bytes rather than characters.

```json
{
  "evt": "turn",
  "role": "assistant",
  "content": [{ "type": "text", "text": "..." }]
}
```